A membership coordinator at a sports club wants agents' contact records to carry an extra piece of information, such as membership level, and asks her developer whether Zoom's API can manage that kind of addition.

The Address Books tag, one group of operations in the Zoom Contact Center API, covers custom fields. According to the Contact Center reference in the Zoom plugin, a partner-built Claude plugin in Anthropic's knowledge-work-plugins repository, they sit under `/contact_center/address_books/custom_fields`. GET lists them and POST creates one, while GET, PATCH and DELETE on `/contact_center/address_books/custom_fields/{customFieldId}` get, update and delete one. To list a single contact's custom fields, the developer calls `ListContactCustomFields`:

```
GET /contact_center/address_books/contacts/{contactId}/custom_fields
```

The same tag manages address book units under `/contact_center/address_books/units`, again with list, create, get, update and delete operations, using `{unitId}` for a single unit.